**Q: How do I run the tfcompat check locally in terraform-provider-anthropic?**

You need three things: Go, Terraform 1.15.0 or later, and a second checkout of the provider to compare against. `tfcompat` is the breaking-change tool in Anthropic's anthropics/terraform-provider-anthropic repository, and it takes an OLD checkout and a NEW one. From the repository root, create the second checkout with a Git worktree and then run the tool:

```sh
git worktree add ../old origin/main
go run -C tools/tfcompat ./cmd/tfcompat -seeds "$PWD/tools/tfcompat/seeds.json" "$PWD/../old" "$PWD"
```

Here `../old`, checked out from `origin/main`, is OLD, and your current directory is NEW. The `-seeds` flag points at `seeds.json`, which holds provider settings that are valid only together.